**Triage Sheet: Matching Customer Complaints to Claude Chatbot Metrics**

Complaints about a car insurance chatbot built on Claude arrive in customers' words. This sheet maps each one to the measure that tracks it and the benchmark to compare against.

*"It didn't get what I wanted."* File under query comprehension accuracy. Reviewers sample conversations and judge Claude's reading of intent, critical next steps and what resolution would look like. Aim for 95 percent or higher.

*"The answer had nothing to do with my question."* File under response relevance, targeted at 90 percent or above. LLM-based grading, where a language model rates the replies, lets this review scale.

*"It wandered off into another subject."* File under topic adherence. The aim is that 95 percent of responses bear directly on car insurance or on what the customer asked.

*"I wanted somewhere to read more."* File under citation provision relevance. Relevant links or sources should appear in 80 percent of the interactions where extra information could help.

*"I needed a person and never got one."* File under escalation efficiency, which sets correct escalations against missed ones and aims for 95 percent or higher. Read it beside the deflection rate, the share of inquiries handled successfully without human intervention. That rate typically aims for 70–80 percent, depending on inquiry complexity.

*"I left angrier than I arrived."* File under sentiment maintenance. Sentiment analysis tools compare the start and end of each chat, and sentiment should hold or rise in 90 percent of interactions.

*A low survey rating with no comment.* This feeds the customer satisfaction score (CSAT), usually gathered through post-interaction surveys, where the goal is at least 4 out of 5.